**Token counting on a request with a schema**

Token counting is compatible with Claude structured outputs, which constrain responses to a JSON schema. When it is given such a request, it counts the tokens and does not compile the schema. This differs from an actual JSON outputs request, where the API compiles the schema before Claude runs, a step that can add latency for a large schema.